**Q: How do stage 2 results feed the other attack-surface-analysis stages?**

In the Claude Security plugin for Claude Code, stage 2 of the attack-surface-analysis pipeline is the Early Reachability Audit, and its output flows in two directions. Backward, it looks at unintended-early paths, meaning code that runs before a boundary such as authentication although nothing about its function requires that. When such a path is reachable in the default configuration and is unused by default functionality, the audit marks it as a candidate for gating in a future stage-1 run. Both conditions must hold. Forward, the authentication boundary and the state guards that the audit records go into the handoff, where stage 3 uses them as enforcement points.